A connector declared in `.mcp.json` is not proof of a working integration, and marking it as working would lead users to believe something is wired up when it isn't. To avoid that, the ✓ mark is reserved for connectors where an MCP tool call really succeeded, while those that are configured but have not been tested get ⚪ plus a single line explaining how to confirm them. This is the probing rule that the `cold-start-interview` skill of legal-builder-hub, in anthropics/claude-for-legal, gives Claude.